Tidy prompts look cheaper, so the developer of a florist's order-issue agent intends to wipe earlier material from its brief sessions as soon as they grow a little. On Claude Platform that lever is context editing, which clears tokens once the prompt passes a set size, and on short runs it can raise the bill.

Anthropic measured this on a 20-issue triage job on Claude Sonnet 5 on August 19, 2026. The baseline, with prompt caching and input trimming on and no further lever, cost $0.42 USD a run. Context editing was set to clear at least 2,000 tokens once the prompt passed 20,000, keeping the three most recent tool uses. That setting cost 73% more than the baseline, as a mean of three runs. The florist's developer should measure cost per run with and without context editing before shipping it.